Yield curve functions, bonds and duration, and exotic Monte Carlo options all appear in the description of one skill in the Claude marketplace on claude.com. That description also lists Heston/SABR/Dupire/rough-vol models, along with Black-Scholes and tree options. The skill whose marketplace listing claims these pricing functions is `pyvar-derivatives`, which is included in the plugin named Pyvar Derivatives.